**The Readiness page in the Claude for Government tenant admin portal**

Readiness tells tenant administrators what is standing between their organizations and using Claude. For each blocking item it lists, the page also indicates where that item gets resolved. It is one of the pages of the Claude for Government tenant admin portal, which only tenant administrators can open.